**Q: My Zoom RTMS handshake comes back with `status_code` 3. What does that mean, and how do I fix it?**

A handshake failure with `status_code` 3 means the signature was generated incorrectly, according to the RTMS troubleshooting guide in the partner-built Zoom Plugin for Claude. The correct signature is an HMAC-SHA256 over a message made of three comma-separated values, `clientId,meetingUuid,streamId`. The client secret is the key, and the result is output as hex:

```javascript
// Message format: "clientId,meetingUuid,streamId"
const message = `${clientId},${meetingUuid},${streamId}`;
const signature = crypto.createHmac('sha256', clientSecret)
  .update(message)
  .digest('hex');
```

Compare your own code with this format: client ID, then meeting UUID, then stream ID.